**Q: Sampling always seemed like one of the cleverest ideas in MCP. What is the reasoning for deprecating it?**

Sampling in the Model Context Protocol (MCP) allows a server to request LLM completions from the client. SEP-2577, created on 2026-04-14, calls it conceptually powerful but says it struggled with adoption. Few clients support it, even though it has been available since the November 2024 specification.

Complexity contributed to that low uptake. A correct implementation needs human-in-the-loop approval, model selection logic, attention to security considerations and, since SEP-1577, tool loop support. SEP-2577 also notes a direct alternative: servers that need LLM capabilities can integrate with LLM provider APIs themselves. Sampling's wire-level behavior stays the same during the deprecation period.